A ski-resort app has an agent that compiles a morning conditions report from three weather and lift-status sites chosen in advance. The developer currently names the sites in the prompt and hopes the agent sticks to them.

Claude Managed Agents lets him state this in configuration. In the `configs` of `agent_toolset_20260401`, he sets `enabled: true` on the web tool the job needs, here `web_fetch`, which reads a URL. Because the sites are known ahead of time, he lists them in `allowed_domains`, a setting that restricts the web tools. The same approach applies to `web_search`.

One more step applies if the agent's environment uses `limited` networking, the only `networking` choice that restricts the two web tools. In that case the three sites go in the environment's `allowed_hosts` too, so they appear in both lists.